An IT administrator at a logistics firm is building an internal dashboard of team members and needs a column showing each person's level of access. He wants the dashboard to recognize every value it might receive, so that no entry shows up as unknown.

In the Claude API's Organization reference, the type that holds this is `OrganizationRole`, and it has nine possible string values:

- `"admin"`
- `"billing"`
- `"claude_code_user"`
- `"developer"`
- `"managed"`
- `"membership_admin"`
- `"owner"`
- `"primary_owner"`
- `"user"`

Some values look alike but are separate: `"owner"` and `"primary_owner"` are two roles, as are `"admin"` and `"membership_admin"`. His lookup table therefore needs nine entries, each spelled exactly as above, in lowercase and with underscores between words.